**Logging a phone call in HubSpot, with its length in milliseconds**

A five-minute call is written to HubSpot as a duration of 300000, because the CRM API measures call length in milliseconds. That number goes in `hs_call_duration`. The remaining key properties describing the call are `hs_call_title`, `hs_call_body`, `hs_call_direction`, `hs_call_status` and `hs_timestamp`, the last of which is mandatory on create. All of them belong to the `calls` object, per the `hubspot` plugin's endpoint reference in anthropics/claude-tag-plugins.

```
POST /crm/v3/objects/calls
{"properties": {"hs_call_title": "Intro call", "hs_call_duration": 300000, "hs_timestamp": "2025-03-10T09:00:00Z"}}
```